Past messages are one of the memory types that Anthropic's guide "Building always-on agents" recommends storing. They are the agent's record of what it has already told the user, kept so that nothing is repeated. The guide offers two ways to keep this record. One is a separate file loaded at the start of each run, a run being a single period of the agent's work. The other is to have the worker, the background service that starts runs, load the agent's last few messages with the user.